# Decision guide: will EndConversation be present in this Claude Code CLI session?

EndConversation is the tool with which Claude ends a Claude Code session. In the CLI it appears only if all four questions below come out in its favor.

**1. Which model is running?** It must be Claude Opus 4.8, Claude Sonnet 5, Claude Fable 5, or a later version of one of those families.

**2. Is this an interactive terminal session?** A regular terminal qualifies. So does a `claude` session in an IDE's integrated terminal, and the JetBrains plugin runs Claude Code that way. Sessions such as these do not get the tool:

- non-interactive runs with `-p`
- sessions through the Agent SDK's TypeScript and Python packages
- GitHub Actions
- cloud sessions

**3. Was the session started with `--bare`?** If so, the tool is absent. Bare mode loads shell and file tools only, so EndConversation is never registered.

**4. Which provider serves the session?** The tool is unavailable on Amazon Bedrock, Claude Platform on AWS, Google Cloud's Agent Platform, and Microsoft Foundry, and in any session signed in through a cloud gateway.

Even in a session that passes all four, work delegated away from the main conversation can't end it. A subagent never receives EndConversation. A background task sharing the main conversation's tool list will see the tool, yet calling it there has no ending effect.

For example, Claude Sonnet 5 in the JetBrains plugin's terminal, started without `--bare` and not routed through a listed provider or gateway, has the tool. The same model on Amazon Bedrock or in a Python Agent SDK application does not.